**Credentials and routing in a Java request to Claude on Bedrock**

Two separate builders split the work when Java calls Claude Opus 4.6 on Amazon Bedrock (`bedrock-runtime`). `MessageCreateParams.builder()` carries the routing choice, since the `us.` model ID selects the US regional endpoint, reached from a covered region such as `us-west-2`. The client builder handles access through the default AWS credential provider chain, by way of `com.anthropic.bedrock.backends.BedrockBackend`:

```java
import com.anthropic.bedrock.backends.BedrockBackend;
import com.anthropic.client.AnthropicClient;
import com.anthropic.client.okhttp.AnthropicOkHttpClient;
import com.anthropic.models.messages.MessageCreateParams;

void main() {
    AnthropicClient client = AnthropicOkHttpClient.builder()
        .backend(BedrockBackend.fromEnv())
        .build();

    var message = client.messages().create(
        MessageCreateParams.builder()
            .model("us.anthropic.claude-opus-4-6-v1")
            .maxTokens(256)
            .addUserMessage("Define polymorphism briefly.")
            .build()
    );
}
```

Stay on a pinned SDK release that predates API version `2026-10-21`, which can trigger a 400 error on Bedrock models numbered 4.6 or lower.